The Start tier gives an organization three standard limits on Claude's Message Batches API. Requests are capped at 1,000 per minute. The processing queue can hold up to 200,000 batch requests, where a batch request is one part of a Message Batch that stays queued until the model has successfully processed it. A single batch can contain up to 100,000 batch requests. All models share these Start tier limits.